`contact_center_variable_log:read:admin` and `contact_center_variable_log:write:admin` are classic Zoom OAuth scopes dedicated to Zoom Contact Center variable logs, distinct from the `contact_center_variable` scopes for variables themselves. The read scope, "View variable log information", covers List variable logs and Get a variable log. The write scope, "Manage variable log information", has a single API, Delete a variable log. The Zoom plugin in anthropics/knowledge-work-plugins lists them in its OAuth reference, `classic-scopes.md`.